A business reporter is profiling an executive and wants to know which companies the man files at, how his roles changed over the years, and when he traded shares. The Archil EDGAR demo, in `managed-agents/self-hosted-sandboxes/archil/` of the GitHub repository anthropics/claude-quickstarts, is built for that question. It runs managed-agent sessions in Archil persistent sandboxes, with the whole SEC EDGAR insider-filing history mounted as a directory.

The reporter asks for a profile of a company or a person. An analyst agent then maps the insiders, their roles and trades over time, and the other companies those people file at, working on the data in place. For several subjects she starts one analyst per subject. All of them read the same disk, and each writes its report back to that disk.